**Kubernetes and Docker Compose compared: loading a self-hosted Claude Managed Agents backup**

On both deployment types, a restore decrypts the backup with `age` (1.4.0 or later) and pipes it to `pg_restore` with `--no-owner --exit-on-error`, targeting a second database whose name ends in `_restored`. In each command, `cma-backup.agekey` and `cma_server-<old-version>.dump.age` stand for the paths of your key and backup. The differences are in naming and retrying.

**Where the names come from.** On Kubernetes, the database and role are in a connection string in the server values file: `migrate.database.url` first, and `database.url` if the first isn't set. You drop the password, which is prompted for, and make any certificate path refer to a local copy. On Compose, the `postgres` container sets `$POSTGRES_USER` and `$POSTGRES_DB`, so you don't edit them.

**Kubernetes load.** An administrator connected to the `postgres` database runs `CREATE DATABASE <database>_restored OWNER <role>;`. The load then uses a `pg_restore` with the database server's major version:

```bash
age -d -i cma-backup.agekey cma_server-<old-version>.dump.age \
  | PGSSLMODE=require pg_restore -d '<connection-string-for-restored-database>' --no-owner --exit-on-error
```

**Compose load.** Creation and loading are chained:

```bash
docker compose exec -T postgres sh -c 'psql -U "$POSTGRES_USER" -d postgres \
    -c "DROP DATABASE IF EXISTS ${POSTGRES_DB}_restored" -c "CREATE DATABASE ${POSTGRES_DB}_restored"' \
  && age -d -i cma-backup.agekey cma_server-<old-version>.dump.age \
  | docker compose exec -T postgres sh -c 'pg_restore -U "$POSTGRES_USER" -d "${POSTGRES_DB}_restored" --no-owner --exit-on-error'
```

It succeeded if `DROP DATABASE` and `CREATE DATABASE` print with no error afterward.

**Retrying after an error.** Fix the cause in either case. On Kubernetes, you run `DROP DATABASE <database>_restored;` yourself and repeat the create and load steps. On Compose, you rerun the command, which begins by dropping any existing `_restored` database.